**Hours, not weeks: choosing pre-built video UI**

"Hours, not weeks" is the timeline that the partner-built Zoom plugin for Claude attaches to one route for adding video calls to a web application. That route also suits teams with no capacity to design their own video interface, teams that want the look to stay consistent with Zoom's, and teams whose needs stop at standard chat, share, participants and settings features. Because it is framework-agnostic, React, Vue, Angular and vanilla JS projects all qualify. The route is the Zoom Video SDK UI Toolkit, a set of ready-made components.